Response time matters to Samir, who built a travel-booking assistant on the Claude API that calls flight and hotel search tools. He runs it with thinking turned off so that Claude doesn't reason at length before it starts. Next sprint he plans to move to Claude Sonnet 5.5 by changing only the model name.

That alone would break the assistant, because Claude Sonnet 5.5 returns an error for API requests that set thinking to `disabled`. The replacement is the `between_tools` setting, which turns upfront thinking off. With `between_tools`, thinking only happens between tool calls, and total response time is the same or faster. Order matters here: Samir should change from `disabled` to `between_tools` before he switches models, so that Sonnet 5.5 never receives a request with the setting it rejects.